`BetaComplianceReviewOrder` is a type in the Review part of the Claude platform's beta Compliance API that expresses a sort direction. It accepts exactly two string values. The value `"asc"` puts the oldest entries first, and the value `"desc"` puts the newest entries first.

```
BetaComplianceReviewOrder = "asc" or "desc"
```